Unlinking is the first step after a customer's OAuth token leaks in Claude Platform Linked billing (beta); a new link comes second. A refresh token that was merely lost needs no unlink: link the customer again. Leaks matter because whoever holds an access token can bill that customer for as long as the token is valid. To prevent them, keep each customer's access token, refresh token and both expiry times in a secret store, with read access limited to the service that refreshes tokens.